The schema for a transcript database at an electric-bike maker has columns for the model's reasoning, attached screenshots, and the list of tools and servers that each agent session had configured. After the first load, those columns are empty in every row.

The data comes from the session transcript endpoints of the Compliance API on Claude Platform, which serve Claude Enterprise data. Transcripts of both local sessions (on users' machines) and remote sessions (in the cloud) carry three kinds of content only: user prompts, assistant responses, and tool activity.

Thinking blocks are excluded, as are images and other binary content. Tool definitions and MCP server configuration are excluded too, so a transcript carries tool activity without the definitions behind it. The developer should drop those columns and model the three kinds that exist. Local transcripts show a placeholder `text` block where binary content was omitted.